**Our webhook for Enterprise Frontier Safeguards is live, so can I delete the scheduled job that rechecks customers?**

Keep it. Several Enterprise Frontier Safeguards (EFS) changes on Claude Platform reach you with no `user_profile.program_status_updated` event:

* The status moves to `pending` because you marked a customer.
* A user profile without EFS approval is declined.
* The change happens before you register the webhook endpoint, or while the endpoint is disabled.
* The last delivery retry for a change fails.
* A user profile is deleted.

A scheduled check is what catches these. The status is in `programs.efs`, which you get by retrieving each profile with `GET /v1/user_profiles/{id}`, because listing profiles returns that field as `null`.